`credentials.retrieve` in the Anthropic Python SDK reads one Claude Tag Bundle credential, and that read belongs at the start of every rotation. Bundles store credentials that let Claude work with outside services from Slack. Check the hosts and settings, including any token endpoint, because they will apply to the new secret and someone else might have changed them. The Claude Tag API is in beta and available to Claude Enterprise organizations only.

```python
import anthropic

client = anthropic.Anthropic()

credential = client.beta.organization.claude_tag.bundles.credentials.retrieve(
    "apc_01SvpyRQK3nN6eH9uhRA7n1q",
    bundle_id="capp_011CZkZjLP1cWxj5EtMmdgbq",
)

print(credential.allowed_hosts)
```